**Self-test: the Claude SDK tool runner and its neighbors**

The tool runner is a helper in the Claude SDKs that runs a developer's tools when Claude calls them. Answer each item before reading the key.

1. A project uses the tool runner with `claude-opus-4-8` and upgrades to `claude-opus-5-6`. Does the feature's status change?
2. Name the platforms that list the tool runner for Managed Agents as well as the Messages API.
3. A team on Microsoft Foundry looks for a Managed Agents entry for the tool runner. What does it find?
4. What form does the tool runner take with Managed Agents, and in which SDK languages?
5. Which feature makes Claude's tool inputs comply with a JSON Schema?

**Key**

1. No. Beta status applies on every model, so the upgrade leaves it as it was.
2. There are two: the Claude API and Claude Platform on AWS. Each lists both APIs, in beta, for all models.
3. It finds none. Microsoft Foundry lists only the Messages API (beta, all models). Four other platforms share that position: Amazon Bedrock, Amazon Bedrock (bedrock-runtime), Claude Models on Google Cloud (Anthropic managed) and Claude Models on Google Cloud (Google managed).
4. It is a session tool runner, offered in Python, TypeScript and Go. When a session issues custom tool calls, it runs the developer's tools to answer them. The agent loop itself is run by the session.
5. Strict tool use. It is the Claude Platform feature for enforcing JSON Schema compliance on the inputs that Claude passes to tools.